Volunteers at a genealogy society have typed up boxes of old family letters, and the society's developer wants Claude to summarize each one. Her TypeScript script sends a letter, waits for the reply, then sends the next. Nobody needs the summaries while the script runs.

Batch processing on the Claude API fits this job: a group of requests goes in together as a Message Batch, and the output is collected afterward. The Anthropic TypeScript SDK keeps this under `client.messages.batches`, where `create()` submits the batch and `results()` reads its output. Call `results()` only once the batch's `processing_status` is `'ended'`.

```typescript
const batch = await client.messages.batches.create({
  requests: [
    {
      custom_id: "letter-001",
      params: {
        model: "claude-opus-5-6",
        max_tokens: 1024,
        messages: [{ role: "user", content: "Summarize this letter: ..." }]
      }
    }
  ]
});

// Later, once processing has ended:
const results = await client.messages.batches.results(batch.id);
```